**Q: How can someone earn 73.3 points in hiring-screener and be reported as a 92?**

A: The hiring-screener skill in Anthropic's Small Business plugin divides by assessed weight, the weight of criteria that could be scored. In its illustrative calculation, a candidate scores 3 on weight 35, 3 on weight 25 and 2 on weight 20, with dashes (cannot assess) on weights 15 and 5:

```
35 × 3/3  = 35.0
25 × 3/3  = 25.0
20 × 2/3  = 13.3
                    73.3 points earned
Assessed weight     80  (100 less the 20 behind the two dashes)
Reported score      73.3 ÷ 80 = 92
```

The skill says always to show assessed weight beside the score. A 92 on 80 assessed weight is a very different candidate from a 92 on 100, and the difference is the questions worth asking them.